Email, docs, and a CRM can be reached from anywhere a person uses Claude, because connectors link those tools to Claude on every surface. Texting Sam about running ten minutes late through Messages, or summarizing notes kept in Apple Notes on a Mac, relies on something further that the Claude desktop app supplies. These add-ons are called extensions, and they are installed from the Extensions area of the desktop app.